**I heard `x-mcp-header` in MCP is an optional extension. Can my client just not implement it?**

That depends on the transport. `x-mcp-header` is an annotation in a tool's `inputSchema` that asks for a parameter's value to be copied into an `Mcp-Param-{name}` HTTP header. Under Model Context Protocol (MCP) revision 2026-07-28, it is optional only for servers, which choose whether to annotate their tools.

A Streamable HTTP client has no such choice. It must support the feature, and whenever a tool definition includes the annotation, it must mirror the designated parameter values into HTTP headers. A client that uses another transport, such as stdio, may ignore `x-mcp-header` annotations entirely.